Benevity is a plugin listed on the Claude marketplace, at claude.com/marketplace/plugins/benevity. Its listing carries the tagline "Find and engage with verified nonprofits," which sums up what it is for. With the Benevity plugin added to Claude, a user can search for trusted causes, either to donate to or to volunteer with. The causes come from Benevity's own database of verified nonprofits.